**What pays for usage on self-managed seat tiers**

Usage on self-managed seat tiers in Claude for government is paid for directly out of a balance, and credit is added to that balance by Anthropic. The same pool of funds may cover just one organization in a tenant, or it may cover several of them. Claude for government calls this pool the billing account.